An orchestra's IT volunteer has stopped one server and wants to hand the organization's administrator every certificate fingerprint tied to it for cleanup. One of those fingerprints also appears beside the server that still answers Claude's ticketing questions.

That shared one has to be struck from the list. In a Claude Enterprise MCP tunnel, revoking a certificate authority (CA) makes requests fail immediately on any install that still uses it, until an Owner adds the CA again or you replace it.

When removing one install, leave each CA whose fingerprint you recorded for a remaining install or added Docker Compose host. Also leave any new CA that one of them still has to move to. Only the departing install's other fingerprints go to the Owner (Owner or Primary Owner), who matches them and revokes them under **Certificates**.